Rafael wrote detailed notes about his repository's layout in CLAUDE.md. When Claude Code sends an agent off to research the codebase, that agent seems unaware of the notes and of which files have uncommitted changes. He suspects he saved the file in the wrong place.

The explanation can be simpler. Two of Claude Code's built-in subagents, Explore and Plan, start without your CLAUDE.md files and without the git status snapshot. Explore is the fast agent for searching and analyzing codebases, and Plan is the agent Claude can use during plan mode to design an implementation. Both omit that material by design, to keep research fast and inexpensive.

If Rafael would rather have Claude read and explore files directly, he can set `CLAUDE_CODE_DISABLE_EXPLORE_PLAN_AGENTS=1`, which removes only these two subagents and requires Claude Code v2.1.198 or later.